To avoid connecting twice to the same Zoom RTMS stream, the complete example in the Zoom plugin's `@zoom/rtms` SDK Quickstart checks whether the stream already has a client before acting on a start event, and returns if it does. Cleanup happens in two places: a stop event calls `client.leave()` and removes the entry, and the `onLeave` callback removes it too. The lookup table is a `Map` named `clients`, whose keys come from `payload.rtms_stream_id`.

```javascript
const clients = new Map();

// inside the rtms.onWebhookEvent handler
const streamId = payload?.rtms_stream_id;

if (clients.has(streamId)) {
  console.log('Already connected to this stream');
  return;
}
```